# How to give Claude file-backed memory in Python

The Python SDK includes `BetaLocalFilesystemMemoryTool`, a ready-made handler for Claude's memory tool that keeps memory files on the local filesystem. The TypeScript SDK ships an implementation under the same name. Paired with the tool runner, which drives the exchange of tool calls and results, it removes the need to write a loop.

1. Import the class from `anthropic.tools`.
2. Create it with a `base_path`.
3. Pass the object in `tools` to `client.beta.messages.tool_runner`.
4. Call `until_done()` to get the final message.

```python
import anthropic
from anthropic.tools import BetaLocalFilesystemMemoryTool

client = anthropic.Anthropic()
memory = BetaLocalFilesystemMemoryTool(base_path="./memory")

runner = client.beta.messages.tool_runner(
    model="claude-opus-5-6",
    max_tokens=1024,
    messages=[
        {
            "role": "user",
            "content": "Remember that customer Acme Corp prefers email follow-ups.",
        }
    ],
    tools=[memory],
)

final_message = runner.until_done()
print(final_message.content)
```

A brand-new store needs no preparation. The class creates the memory root before Claude makes its first call, so an opening `view` of `/memories` succeeds. The result is the normal directory header plus one line giving the size and path of the empty directory.

That header reads `Here're the files and directories up to 2 levels deep in {path}, excluding hidden items and node_modules:`. In the recommended format, each entry below it is a human-readable size such as `5.5K` or `1.2M`, a tab, and a path. The listing stops at 2 levels and omits `node_modules` and files whose names begin with `.`.

When local files stop being the right fit, subclass `BetaAbstractMemoryTool` in Python to put memory in a database, cloud storage or encrypted files. C# uses the same class, TypeScript uses `betaMemoryTool`, and Java implements `BetaMemoryToolHandler`.